Priya maintains a web app alone and often has two jobs going at once: a new login feature and an urgent bug fix. When she opened two Claude Code sessions in the same folder, both edited the same files and their changes got tangled together.

Git worktrees fit this problem. A git worktree is a separate working directory that has its own files and its own branch, while sharing the repository history and remote with the main checkout. If each Claude Code session runs in a worktree of its own, each one gets a separate copy of the files to edit. Priya can let one session build the login feature while the second fixes the bug, and neither overwrites the other.

She starts the feature session like this:

```bash
claude --worktree feature-auth
```

For the bug fix, she runs the same command in another terminal under a different name.